A product manager at a software startup has a release coming up. He needs a short animated piece announcing the launch, a clip explaining how the new feature works, and a moving demonstration of the interface. He wonders whether one Claude plugin could cover all three.

The Claude marketplace listing for Stewdio says the plugin is used to design and edit motion graphics and visual assets. Among the things it names are product launch animations, feature explainers, animated UI demos and brand assets, so each of his three pieces matches a type the listing mentions. The listing's method is to describe what he wants to make to Claude and then refine the result in Stewdio's visual editor. These descriptions are the listing's own claims about the plugin.